**A retirement date in the past does not prove retirement**

Suppose a script calls List Models (`GET /v1/models`, beta Claude API), compares each model's scheduled retirement date in `retires_at` with today's date, and marks every model with an earlier date as gone. That logic gives wrong answers. For a model still in the `deprecated` stage, an elapsed date means only that retirement is overdue. The reliable test is the model's current stage, reported in `lifecycle`. Models whose stage is `retired` appear in the list only when `retired` is requested explicitly through the `lifecycle[]` query parameter.